**Clone access is not enough for a GitHub trigger**

Having run `/web-setup` in the Claude Code CLI gives repository access for cloning, and stops short of what a GitHub trigger on a cloud scheduled task needs. The command leaves webhook delivery off and installs no app. A further installation on the subscribed repository is required regardless of which surface, web or CLI, sets up the trigger, and the web UI asks for it if it is absent. The missing piece for this research preview feature is the Claude GitHub App.